Before handing a shared environment over to several labs, a core facility manager wants proof that scvi-tools can build and train a model there. A successful import is not enough for her, and she does not want a long run.

The quick installation test in the bio-research plugin's scvi-tools environment setup reference (repository anthropics/knowledge-work-plugins) fits that need. After loading a sample dataset, it registers the data with `setup_anndata`, using the `counts` layer and `cell_source` as the batch key. It then creates an scVI model with `n_latent=10` and trains for a single epoch, which confirms that training works.

```python
import scvi

adata = scvi.data.heart_cell_atlas_subsampled()

scvi.model.SCVI.setup_anndata(adata, layer="counts", batch_key="cell_source")
model = scvi.model.SCVI(adata, n_latent=10)
print("Model created successfully")

model.train(max_epochs=1)
print("Training works!")
```

Seeing both messages tells the manager that model creation and the one-epoch training run finished.